**What's the difference between a vault and a credential? I keep seeing both words in Claude Managed Agents.**

One contains the other. In Claude Managed Agents, which is in beta, a vault is the resource that stores credentials, and Anthropic manages those credentials on your behalf. A credential is one individual secret kept inside a vault, such as a single bearer token for an MCP server.

The API paths show the same relationship. Vaults live at `/v1/vaults`, and the secrets in a given vault live at `/v1/vaults/{vault_id}/credentials`. In the Python and TypeScript SDKs, you work with the container through `client.beta.vaults` and with the individual secrets through `client.beta.vaults.credentials`.